**Does `response_format` behave as it does on OpenAI once the OpenAI SDK is aimed at Claude? I use all the types, and my schemas carry a few homemade annotation keys.**

No, the rules are narrower. Anthropic's OpenAI SDK compatibility layer takes a single form of `response_format`: `json_schema` with `strict: true`. Setting `json_object` or `text` gets a 400 error.

Whether your annotation keys survive depends on the model. Except on Claude 5.5 and earlier models, a schema that contains a keyword outside JSON Schema, such as a custom `x-order`, is rejected with a 400 error, so strip those keys.

One non-standard keyword is allowed through: `nullable`. The layer accepts it on strings, numbers, booleans, arrays, and enums. It returns a 400 error on objects, next to `anyOf`, `allOf`, or `$ref`, and inside `allOf`.